A fintech analyst is preparing a slide on how well automated support performs in banking. He needs a reported example with two numbers: how many queries get closed without a person, and how happy customers are afterward.

Anthropic's customer case study on Gradient Labs supplies both. It reported that, with Claude, Gradient Labs achieved 80-90% resolution rates for customer support automation, with customer satisfaction outcomes as high as 98%. Gradient Labs builds an AI customer support platform for financial institutions, and its resolution rate refers to queries handled end to end without human intervention. On the slide, the analyst should present 98% as the upper figure ("as high as") rather than as an average, and credit both numbers to Anthropic's case study.